**My Claude Enterprise MCP tunnel's new pods on Kubernetes won't go Ready, but the old ones are still serving. Can I leave it until tomorrow?**

Don't wait. Correct whatever stalled the rollout immediately, because the remaining old pods serve only until they restart.

The change isn't finished in this state either. On Kubernetes, a change is complete when both conditions are met: no old pod is left, and each new pod is Ready, which for this tunnel means connected to Anthropic. You can see the state of the pods with:

```bash
kubectl -n mcp-tunnel get pods -l app.kubernetes.io/component=gateway
```

Use your own install name in place of `mcp-tunnel` if the install has a different one.